To list Zoom Rooms, read their details and see their top issues on the Dashboard, an app uses the APIs List Zoom Rooms, Get Zoom Rooms details and Get top 25 issues of Zoom Rooms. The classic OAuth scope list in the partner-built Zoom plugin for Claude places exactly these three under a scope covering all users' Zoom Room usage statistics and information, named `dashboard_zr:read:admin`.